**Our prompt cache stopped hitting mid-thread. We didn't touch the messages or system prompt; we only added one field to the output schema. Related?**

Yes, that edit explains it. In the Claude API, the schema for JSON outputs lives in `output_config.format`, and changing that value invalidates any prompt cache for the conversation thread. Adding a field is a change to the format, even when the messages and your system prompt are identical to the previous turn.

To avoid this cause of invalidation, send the same `output_config.format` on every request in the thread. If later turns will need the extra field, put it in the schema from the first turn. When a different format really is needed partway through, expect the thread's existing cache to be invalidated at that point.